**Entries in `configs` of the built-in agent toolset**

`configs`, on the Managed Agents `agent_toolset_20260401` toolset, accepts one override object per built-in tool. Overrides exist for tools including `bash`, `edit`, `read`, `write`, `glob`, `grep` and `web_fetch`. In each object, `name` is required and must equal the tool's name exactly. `type` takes the same string but is optional. The toolset is part of the body of the Claude API's beta Create Agent endpoint, `POST /v1/agents` (header `anthropic-beta: managed-agents-2026-04-01`).

```json
{
  "type": "agent_toolset_20260401",
  "configs": [
    {"type": "grep", "name": "grep", "enabled": true},
    {"name": "edit", "enabled": false}
  ]
}
```